Over a growing season, a vineyard's irrigation agent accumulates session logs, saved notes about each plot, and older versions of those notes. Its developer wants to list which of these the company's encryption key protects.

The agent is built on Claude Managed Agents (beta). With customer-managed encryption keys (CMEK) on Claude Platform, the customer's key encrypts Managed Agents data including:

- agent configurations, environments, and webhooks
- sessions and their events
- memory stores (beta), along with their memories and memory versions
- dreams (research preview)

The plot notes and their earlier versions, kept as memories in a memory store, are therefore covered. One Managed Agents item goes on a different list: vault credential values, such as OAuth tokens and client secrets, are encrypted with Anthropic's key. Data written before the customer's key took effect also remains under Anthropic's key.